# Decision guide: is the cheaper or faster arm really better?

In a sweep, each model or configuration under comparison is an arm. When one arm looks cheaper or faster, the questions below help decide whether the gap belongs to the model or to the test rig. They follow the metrics checks in the audit checklist of the `eval-audit-and-sweep` skill, from Anthropic's "Picking the Right Model" workshop.

**Were tokens estimated from string length?** If so, distrust the cost ranking, because such estimates are routinely off by enough to reverse it. Record input and output tokens per trial from the API response's usage block, along with cache-read and cache-write tokens where the API exposes them.

**Does any arm benefit from prompt caching?** Then log cache-read tokens for every trial and report each arm's cache-hit rate. If the rates differ materially, flag the comparison. A warm cache against a cold one makes differences in cost and in time-to-first-token (TTFT) partly an artifact of run order or cache configuration.

**Was throughput divided by total wall-clock time?** If the denominator includes prefill, retries and queueing, the arm with more transient errors is systematically penalised. Recompute output-tokens-per-second (OTPS) as output tokens divided by (TTLT − TTFT) for the successful attempt, where TTLT is time-to-last-token. That interval is the decode phase alone.

**Are retries folded into the latency number?** Split them out. Attempt count, total wall-clock time including retries and backoff, and each failed attempt's reason belong in their own fields. Use the clean TTFT, TTLT and OTPS to compare models, and the wall-clock to understand a real user's experience.

**Is the task multi-turn or tool-using, with one total per episode?** Then a slow tool or costly retrieval step is indistinguishable from a slow or costly model. Record tokens, cost and timing per model call and per tool call.